**Finding a cloud cost anomaly with Claude Cowork: the workflow and its connectors**

"Find the cloud cost anomaly" is an Engineering use case from Claude Academy that runs in Claude Cowork and is listed at 10 minutes. Its product is a report that answers three questions about a cloud bill: where the spending jumped, what caused the jump, and who is responsible for fixing it.

A billing export shows amounts, while the explanation for a change usually sits in other systems. The workflow therefore uses connectors, the links that let Claude work directly with a team's tools. You add one connector for each tool you want Claude to use, and the permissions and access remain under your control.

Three connectors belong to this workflow:

- **Snowflake** gives Claude the ability to query the cost-and-usage tables in the data warehouse. The benefit is consistency, because the anomaly report is built on the same data that Finance sees.
- **Datadog** supplies the operational picture. With it, Claude can correlate a cost spike with the traffic, deploy, or job that ran during the same window of time.
- **GitHub** is the one connector marked optional. When it is present, Claude can check what merged into the owning service around the date on which the spend changed.

Each connector serves a different part of the report. Snowflake helps establish that a line really moved, Datadog shows what was running when it moved, and GitHub adds the code changes that landed near that date.